Testers of Ingrid's travel connector report that Claude shows a web address but lets them only decline. Her remote Model Context Protocol (MCP) server sends people to a page whose host name has a label beginning with `xn--`.

This is a link request in MCP elicitation (specification version 2026-07-28), which asks the person to open a URL in their browser during a tool call. In a chat conversation, Claude shows the URL before the person opens it, and when Claude refuses a link the person can decline but not continue. Ingrid's URL has to meet these rules:

- It uses `https`.
- It contains no user name or password.
- Its host name is ASCII, with no label that starts with `xn--`.
- It doesn't point to an Anthropic site. In chat, Claude refuses claude.ai, claude.com, and some other Anthropic sites.